**Which `CLAUDE.md` files did my cloud session load?**

*Question:* Using Claude Code on the web. How do I check whether the cloud session actually picked up my `CLAUDE.md`?

*Answer:* Try the `/memory` command in the session:

```
/memory
```

Claude Code 2.1.348, released on December 15, 2026, added `/memory` to some cloud sessions in Claude Code on the web. In those sessions it shows the `CLAUDE.md` files that the session loaded, so you can look for yours in the output. The addition covered some cloud sessions, not all of them, which means the command may be missing from the particular session you're working in.